Consuming 1,000 tokens on US-only infrastructure uses up 1,100 tokens of committed capacity, because every token sent with `inference_geo: "us"` counts as 1.1 against the committed TPM (tokens per minute). Prompt caching and other pricing multipliers change burndown rates along the same lines. This accounting for Claude API requests to Claude 4.6 and later models matters to organizations that hold a Priority Tier commitment.